A spreadsheet copilot has two habits. Pressing "plan first" swaps in a different system prompt, and its callable macros are listed by name in that prompt behind one generic dispatcher tool, so installing a macro rewrites the list. On Claude Haiku 5.5, which has preserved thinking, both habits are edits: the Claude API requires the `system` prompt to match what each earlier `thinking` block's `signature` recorded, and otherwise drops the reasoning (`drop_block`) or fails the request (`error`).

Each change has an appended-message form. A mode's instructions, whether for plan or read-only, are delivered as a new message at the end of the conversation while the system prompt stays in place. A change to the dispatcher's tools is announced the same way, for example "You can now call X", with the prompt held fixed. Nothing already sent is altered in either case.